Lowering the noise floor of an eval, while hill-climbing a Claude-powered app against it, is done by adding reps (repeated runs of each case) or by adding cases. The noise floor is the score movement chance alone produces, and a change with an effect below it is kept or reverted largely by luck. Because neither the eval set nor the budget changes without going back to the user, extra reps or cases are offered in the round's status message rather than added silently.